**Reading the NOS listing in two languages: an English and Dutch comparison**

The Claude marketplace entry for NOS, a connector (an add-on that supplies Claude with tools) for viewing the latest news, presents its text in both English and Dutch. Setting the versions next to each other shows that they make the same offer.

| Part of the listing | English | Dutch |
|---|---|---|
| Tagline | View the latest news | Bekijk het laatste nieuws |
| Opening sentence | Stay up to date with the NOS connector in Claude. | Blijf bij via de connector van NOS in Claude. |
| Second sentence | Easily ask your news questions and get answers based on the best of nos.nl. | Zo stel je gemakkelijk je nieuwsvragen en krijg je antwoord gebaseerd op het beste van nos.nl. |

On the page itself, the two halves of the tagline form a single line, "View the latest news - Bekijk het laatste nieuws". Each version of the description makes the same claim on the connector's behalf: a person asks Claude a question about the news, and the reply draws on what the listing calls the best of nos.nl.

One part of the entry is not translated. Under the heading "Tools," the listing names the connector's two tools once, as `latest_articles` and `search_articles`, so readers of either language see the same identifiers.

The entry is published at claude.com/marketplace/plugins/nos, where an "Add to Claude" link appears beneath the tagline.